**Sandbox settings in the project are ignored**

Leila's team keeps `allowUnixSockets` and `httpProxyPort` in the project settings of their repository. They also run Claude Code with `CLAUDE_CODE_SUBPROCESS_ENV_SCRUB=1`. After an update neither setting had any effect, and Leila considered copying them into her local settings.

That copy wouldn't work. Claude Code 2.1.359 (January 5, 2027) changed `CLAUDE_CODE_SUBPROCESS_ENV_SCRUB=1` to ignore sandbox settings such as `allowUnixSockets` and `httpProxyPort` in both project and local settings.

The settings have to move to one of three places:

- user settings
- `--settings`
- managed settings

Leila moves the two entries into her user settings. An administrator could place them in managed settings, and a scripted run could supply them with `--settings`.